`backend "s3"`, placed in a `backend.tf` file, is the remote state setup that the Claude apps gateway AWS Terraform README (anthropics/claude-code) recommends for teams, so that state is shared, locked and kept out of git. The block names a bucket, a key and a region. `use_lockfile = true` turns on S3-native locking and needs Terraform 1.10 or later; setting `dynamodb_table` is the alternative.

```hcl
# backend.tf
terraform {
  backend "s3" {
    bucket       = "<your-tf-state-bucket>"
    key          = "claude-gateway/ecs"
    region       = "us-east-1"
    use_lockfile = true # S3-native locking (Terraform >= 1.10); or set dynamodb_table
  }
}
```